**Q: I'm writing a cleanup script that deletes several chat files in a loop through the Compliance API, and I'd like each log line to show which file went away. Does the response tell me that?**

It does. The Delete file endpoint of the Claude API's Compliance API, `DELETE /v1/compliance/apps/chats/files/{claude_file_id}`, returns a string field called `claude_file_id` that holds the ID of the file that was deleted:

```json
"claude_file_id": "claude_file_xyz789"
```

Have your script read that field from each response and write it to the log. The response also carries an `id` field with the same value, but `id` is deprecated, so use `claude_file_id`. Review your list of IDs before the loop runs, since every deletion is permanent.